**A signed-in developer matches no upstream's `groups` list in Claude apps gateway**

When all upstreams in Claude apps gateway are restricted by `groups` and a session holds none of those groups, that developer's requests fail. An upstream without `groups`, placed last, would serve such developers. Alternatively, put the person in one of the listed groups at the identity provider, a change the gateway picks up when their token next refreshes. Where the provider left groups out but serves them from its userinfo endpoint, use `oidc.userinfo_fallback: true`. The developer sees `API Error: 400 you aren't in a group that can use this gateway. Ask your administrator to add you to one`.